**One line for the climbing gym's server**

A climbing gym's class-scheduling agent runs on self-hosted Claude Managed Agents under Docker Compose. A session has shown `pausing` for over a minute, and the developer needs to end that session's sandbox.

Having paused the session's own agent, he can do it with a single command that finds the container by its session label and kills it. He puts in his own session's ID:

```bash
docker kill $(docker ps -q \
  --filter label=cma-server.session=sesn_local_011CZkZAtmR3yMPDzynEDxu7)
```

If nothing matches, he checks the ID and the Docker host. A team that runs its own workers does this step differently: it stops the container or VM that runs the session's tools.

The stop loses memory edits that the worker hasn't uploaded. Two steps follow it: force-stopping the session's work item, its entry in the environment's queue, and revoking and replacing each credential that the sandbox could read.